**Q: I pushed a small fix to a branch that our dependency bot opened a PR from, and now PR Steward says `PR Steward didn't start: it pushes commits to a pull request's branch`. Did I break something?**

Your push is a likely explanation, since this comment can appear after a person pushes to the branch. PR Steward, the Claude Code feature that works on GitHub pull requests, posts it on a bot's pull request when it can't tell from GitHub that the bot created the branch or pushed to it last. The next step is your decision. If you want PR Steward to push to that branch as well, comment `@claude steward` on the pull request.